**Telling a credential ID from a Bundle ID in Claude Tag**

The prefix of an identifier shows what it refers to. A string such as `capp_011CZkZjLP1cWxj5EtMmdgbq` begins with `capp_` and names a Claude Tag Bundle. A string such as `apc_01SvpyRQK3nN6eH9uhRA7n1q` begins with `apc_` and names a credential, a secret held by that Bundle. In the response of the Claude API's beta Update Bundle Credential endpoint, the first appears as `bundle_id` and the second as `id`, inside an object marked `"type": "bundle_credential"`.